Long test suites run as background tasks in the Claude Code sessions at Mateo's game studio. He wants a session to keep counting as busy for a full minute after such a task ends, so that the turn that reads the results has time to begin.

On a self-hosted runner, the process that executes cloud sessions on your own hosts (public beta on Team and Enterprise plans), this hold is `SELF_HOSTED_RUNNER_BG_RESULT_GRACE_MS`. It sets how long the runner considers a session busy after a background task finishes while the follow-up turn hasn't started. The default is `30000` milliseconds, and it's read only from the environment:

```bash
export SELF_HOSTED_RUNNER_BG_RESULT_GRACE_MS=60000
```

Mateo can change the length but can't switch the hold off, because `0` or an unusable value falls back to the default. The setting requires Claude Code v2.1.228 or later.